Auth errors in the Zoom Video SDK form the 1000+ range of its error codes, and the Zoom plugin's "Common Issues" guide for Windows lists five. Auth_Error (1001) calls for checking the JWT token. Auth_Empty_Key_or_Secret (1002) is solved by providing credentials, and Auth_Wrong_Key_or_Secret (1003) by verifying them. Auth_DoesNot_Support_SDK (1004) calls for checking the SDK version. For Auth_Disable_SDK (1005), the listed solution is to contact Zoom support.